Helen's team already ships a windowed Windows application for property tours and is adding live video. She has read that console programs must add their own message handling to get events, and asks whether her app needs the same. According to the Windows troubleshooting guide in the Zoom plugin for Claude, GUI applications using standard `WinMain` already have a message loop:

```cpp
MSG msg;
while (GetMessage(&msg, NULL, 0, 0)) {
    TranslateMessage(&msg);
    DispatchMessage(&msg);
}
```

Having the loop in the code is not enough, though: it must actually be running for Zoom Video SDK callbacks to fire, since the SDK posts events to the thread's message queue. In the guide's example, `WinMain` creates the window and initializes the SDK, then enters this loop. Helen can confirm that it runs by adding logging to it, which should print continuously.